By default, memories listed from a memory store through the Anthropic Terraform provider come back with `content` set to `null`. That is the effect of the "basic" setting. Getting the content requires the other available setting, "full", under which each page is limited to 20 items at most. Both settings are values of the `view` argument on the `anthropic_beta_memories` data source.

```hcl
data "anthropic_beta_memories" "with_content" {
  view            = "full"
  memory_store_id = "memstore_..."
}
```